**Will Claude Opus 4.8 notice that my prompt is a coding task and raise its effort level by itself? Python SDK.**

An omitted effort value means `high` on both Claude Opus 4.8 and Claude Opus 4.7. The recommended starting level for coding and agentic use cases is `xhigh`, so name it in the Messages API request. Whatever value you send replaces the default.

```python
client = anthropic.Anthropic()

response = client.messages.create(
    model="claude-opus-4-8",
    max_tokens=64000,
    messages=[{"role": "user", "content": "Plan a migration of this service to async I/O"}],
    output_config={"effort": "xhigh"},
)
```

The large `max_tokens` gives the model room to think and act at that level. If you already tuned against Claude Opus 4.7, its effort guidance applies to Claude Opus 4.8 as well.